**The lead's share of the specialist pattern**

The lead in the Claude Managed Agents (beta) specialist pattern for code changes is more than a relay for the reports of its specialists, the single-skill agents on its roster. It writes the change itself. It gives the test writer a self-contained brief and sends the reviewers their brief. When findings come back, it removes duplicates and checks every remaining finding against the code. The fix and the summary also stay with the lead rather than going to a specialist.